# Troubleshooting text placement on non-fillable PDF forms (pdf skill)

When a PDF has no fillable fields, the pdf skill in Anthropic's anthropics/skills repository has Claude place text according to bounding boxes listed in fields.json. Its FORMS.md guide sets one check before the form is filled and another afterward.

**Before filling: overlap and size.** The script `check_bounding_boxes.py` reads fields.json and reports intersecting bounding boxes, because these would make text overlap. It also reports entry boxes that are too small for the specified font size.

**After filling: position.** Claude's last step is to render the finished document by running `python scripts/convert_pdf_to_images.py <output.pdf> <verify_images/>` and to verify the text placement in the resulting images.

**When the text is mispositioned.** What to examine depends on how the coordinates were obtained.

*Were the fields located with Approach A?* This is structure extraction, which records the form's elements in form_structure.json. Confirm that fields.json uses the PDF coordinates from form_structure.json and declares `pdf_width`/`pdf_height`.

*Were they located with Approach B?* This is visual estimation from page images, the fallback for scanned or image-based PDFs where structure extraction found no usable text labels. Confirm that the image dimensions match and that the coordinates are accurate pixel values.

*Were they located with the Hybrid Approach?* This method combines structure extraction with visual estimation for the elements extraction missed, so some fields were converted from image coordinates to PDF coordinates. Confirm that the coordinate conversions for those visually estimated fields are correct.